**Q: Shortest list of env vars that switches on Workload Identity Federation in the Anthropic SDK? Guessing workspace is one of them.**

Three variables, and the workspace is not among them:

```bash
export ANTHROPIC_FEDERATION_RULE_ID="fdrl_..."
export ANTHROPIC_ORGANIZATION_ID="<organization UUID>"
export ANTHROPIC_IDENTITY_TOKEN_FILE="/var/run/secrets/anthropic.com/token"
```

`ANTHROPIC_IDENTITY_TOKEN`, holding the JWT itself, can replace the file variable. All three pieces must be set, or this direct environment-variable path stays off. Once they are, the SDK assembles the `POST /v1/oauth/token` exchange on its own, and the client needs no constructor arguments.

`ANTHROPIC_WORKSPACE_ID` is read too, but activation doesn't depend on it. You still have to supply it when the federation rule is enabled for all workspaces or for more than one.